**I thought any cache hit in my Claude prompt gets billed as a read. Is there a case where a hit is ignored?**

There is one in mixed-TTL prompt caching, where a request combines 5-minute and 1-hour lifetimes. The Claude API bills cache read tokens up to position `A`, the token count at the last cache hit. A hit on an entry that was cached with a 5-minute TTL doesn't count toward `A` if a 1-hour `cache_control` block after it is a cache miss.

In that case, `A` falls at the last hit that does count, or at 0 if there is none. Tokens from `A` up to the last 1-hour block after it are then charged as 1-hour cache writes.